An infrastructure engineer at a company that runs on two clouds wants Claude to look things up from the team's Slack channel. He holds an AWS access key pair and a Google service-account JSON key, and one Google Cloud service sits behind Identity-Aware Proxy.

Claude Tag custom connectors have three cloud options under **Credential type**:

- **AWS SigV4** makes signed requests to AWS service endpoints with an access key pair.
- **GCP access token (with Service Account Key)** reaches Google Cloud APIs through a service-account JSON key. Google Workspace services such as Drive and Calendar use this type too.
- **GCP IAP (with Service Account Key)** is for Google Cloud services behind Identity-Aware Proxy.

With the **Owner** role or the **Claude Tag Admin** permission, he selects **Custom connector** at the bottom of the **Add a connector** list and picks the matching type for each service.